An engineer at a game studio wrote a benchmark for character dialogue that tries five settings against one Claude model, and she now wants to point the same script at several other models. The setting is effort, which controls how many tokens Claude spends on a response in the Claude API. Her Python loop runs over `("low", "medium", "high", "xhigh", "max")`.

That list cannot be assumed to fit every model. Effort levels differ by Claude model, and support for `max` and `xhigh` is limited to some of them. Anthropic's Effort documentation lists the models that support those two levels.

Before each run, she should check the model against that list and remove any level it lacks. For a model with neither top level, the loop becomes `for effort in ("low", "medium", "high"):`.